**`Move to background and exit` during a dynamic workflow**

`Move to background and exit` is a choice Claude Code can offer when you exit while a dynamic workflow (a script orchestrating many subagents) is running. After choosing it, or after backgrounding the session another way, check the background session. If the run hasn't continued, ask Claude in that session to relaunch the workflow. Claude Code may ask you to approve the relaunch first, depending on your permission mode. When agent view lists the session under `Needs input`, attach to it and answer the approval prompt.